**Q: So in the Claude Code Migration Kit the loop agents never commit, and the session running them does it instead. Have I got that right?**

That's right. In the Claude Code Migration Kit's process, commits happen at batch boundaries, and the orchestrating session makes them, not the loop agents. This fits the rest of the kit's git policy. Its `settings.json` template denies mutating git commands, since one agent's `git reset` or `git checkout` in a shared worktree destroys the in-flight work of the others. Until the orchestrating session makes the batch commit, translated outputs remain untracked files, which is also why `git clean` is denied.